**Q: Users upload whatever they like, and my coordinates assume no downscaling. Is there a switch in the Claude API to refuse images instead of shrinking them?**

There is, set per image. By default, an image over the model's long-edge or visual-token limit is resized silently. Add this field to the image block:

```json
"transformations": {"oversized_image": "error"}
```

An image that would have been resized now gets a 400 response naming the size that fits, so you can resize to those dimensions and send again. What counts as oversized depends on the model: 2576 px and 4784 visual tokens on Claude 4.7 and later, 1568 px and 1568 tokens on all other models.